**Can a profile or the shell supply Terraform's organization pin?**

No. Even when a profile file or the environment already carries the right IDs, the Anthropic Terraform provider treats them as details of the credential, such as which workspace a profile signs in to. That holds for a profile file's `organization_id` and `workspace_id` settings and for the federation environment variables `ANTHROPIC_ORGANIZATION_ID` and `ANTHROPIC_WORKSPACE_ID`. The pins, meaning the provider's own `organization_id` and `workspace_id` arguments, have to be written in the provider block, where the Claude API requires the first one:

```hcl
provider "anthropic" {
  organization_id = "00000000-0000-0000-0000-000000000000"
}
```